`BrowserRefTarget`, in the Claude Messages API, points at a page element by means of a reference returned by an earlier `read_page` or `find` result. Two limits apply to such references. Each is scoped to the tab that produced it, and each becomes stale after navigation or a major re-render of the page.

```json
{ "type": "ref", "ref": "ref_7" }
```